# Non-blocking delegation in coding agents built on Claude Fable 5.1

A coding agent often divides its work among several model instances. The lead agent holds the overall task and hands pieces of it to subagents, which complete those pieces and report back. The harness, meaning the application code that runs tools and passes messages to the model, determines what the lead does while a subagent is busy.

One possible design is blocking: the lead delegates a piece of work and can do nothing until the answer arrives. When Claude Fable 5.1 is the lead, avoid imposing this pause for every subagent. Let the lead carry on with its own work while delegated tasks run. On coding tasks, this shortens the average time to completion, and quality, token usage, and cost stay similar.

The non-blocking arrangement has three parts:

1. **Launch.** The tool that starts a subagent returns at once.
2. **Delivery.** Each subagent's result reaches the lead in a later `user` message, sent when the result is ready.
3. **Waiting.** A separate tool lets the lead wait for a result when it decides that it needs one.

Together, these parts move the decision to pause from the harness to the model.

The improvement describes an average over many runs. Claude Fable 5.1 still often waits for its subagents even when it is free to continue. The saved time comes from the runs in which the lead picks up other work in the meantime, so a single transcript that shows the lead waiting does not mean the setup is broken.